# Questions and Answers on MCP Authorization Compliance

These answers cover the Model Context Protocol (MCP) authorization specification, version 2026-07-28.

**Did MCP invent its own authorization scheme?**
No. The mechanism is based on established specifications and implements a selected subset of their features, with the aims of security, interoperability and simplicity.

**Which RFCs does it draw on?**
There are six: RFC 6750 (Bearer Token Usage), RFC 7591 (Dynamic Client Registration, which MCP treats as deprecated), RFC 8414 (Authorization Server Metadata), RFC 8707 (Resource Indicators), RFC 9207 (Authorization Server Issuer Identification) and RFC 9728 (Protected Resource Metadata).

**What else is on the list?**
Two IETF drafts and two OpenID documents complete it. The drafts are OAuth 2.1 (draft-ietf-oauth-v2-1-13) and OAuth Client ID Metadata Documents (draft-ietf-oauth-client-id-metadata-document-00). The OpenID documents are OpenID Connect Discovery 1.0 and OpenID Connect Dynamic Client Registration 1.0.

**Our authorization server secures only confidential clients. Is that enough?**
It is not. An authorization server, which issues the access tokens used at an MCP server, MUST implement OAuth 2.1 with appropriate security measures for both client types, confidential and public.

**Our MCP implementation uses a transport that is neither HTTP-based nor STDIO. What is required?**
The authorization flow is defined for HTTP-based transports. When an implementation on an alternative transport supports authorization, it MUST follow established security best practices for its own protocol.

**Does the same rule cover STDIO?**
STDIO has its own rule. Implementations on that transport SHOULD NOT follow the authorization specification, and they retrieve credentials from the environment instead.